After halting an invoice-matching agent, an accounting-software developer wants proof that the stop took hold, plus a list of the sessions and environments to inspect.

On a self-hosted Claude Managed Agents server, the Python SDK can do the checking, even though it has no method for the pause itself:

```python
client = Anthropic()

agent = client.beta.agents.retrieve("agent_local_011CYm1BLqPXpQRk5khsSXrs")
print(agent.to_dict().get("status"))

for session in client.beta.sessions.list(agent_id=agent.id, include_archived=True):
    print(session.id, session.environment_id, session.status)
```

He reruns it until the agent's `status.type` is `paused`, which usually takes no more than 30 seconds. The loop prints each session's ID, environment ID and status, and `include_archived=True` adds archived sessions to the list. Only an administrator sees all of the agent's sessions, so a list fetched with a non-administrator's token may be incomplete.